**Open-file limit in Claude for M365 cross-app mode**

Cross-app mode in the Claude for M365 add-ins lets Claude read from one Microsoft 365 app and make changes in another within a single conversation. In Excel, PowerPoint, and Word, its reach covers only the files that are currently open. Claude can read from and write to an open workbook, presentation, or document, but a closed file is outside what it can read or change. The mode is available on Pro, Max, Team, and Enterprise plans with a direct Claude account sign-in.